An integration test for a campsite-booking platform tears down its fixtures by removing every revision of a test instruction folder one at a time, then the empty folder. Since the team stopped sending `skills-2025-10-02`, the test fails with a 400 on the last revision.

The folder is an Agent Skill, and the Skills API delete rules reverse without that beta header. Under the beta, deleting a Skill's only version was allowed and left a Skill with no versions, while deleting the Skill returned a 400 as long as any version existed. Without the header, deleting the only version returns a 400; a replacement must be uploaded first, or the Skill deleted. Deleting the Skill now removes all of its versions too, so the Python teardown is one call:

```python
client.skills.delete(skill_id="skill_01AbCdEfGhIjKlMnOpQrStUv")
```

Code that relied on the old refusal as a safeguard needs its own check.